Kofi is on call for a video game studio's IT team. His alert bot pings him whenever someone edits which login system an email domain uses for Claude, yet twice this week he investigated and found everything unchanged.

The bot is reacting to `org_domain_sso_routing_updated` (object `OrgDomainSSORoutingUpdated`) in the Claude Compliance API activity feed, `GET /v1/compliance/activities`. This activity records that a verified domain's single sign-on routing was saved or changed. A save alone produces it, so it does not always indicate a real change.

The activity lists the identity provider connections that the domain's users sign in through, both before and after. When a save changed nothing, the two lists are the same:

```json
{
  "type": "org_domain_sso_routing_updated",
  "domain": "example.com",
  "previous_idp_connection_ids": ["idpc_01Ab..."],
  "idp_connection_ids": ["idpc_01Ab..."]
}
```

Kofi updates the bot to compare `previous_idp_connection_ids` with `idp_connection_ids` and to alert only when they differ.